**Q: Server-side clearing on the Claude API wipes the whole tool result, but I want to keep one line from it. What are my options?**

Run a client-side rolling buffer, meaning your own code edits the message array and decides what survives and when. It is the choice when you need finer control than context editing or compaction offers. Server-side context editing swaps an entire tool result for a generic placeholder. Client-side, you can collapse a bulky result to a one-line extract, leave small results untouched, and time the prune to protect a cached prefix.

Check your model first. On Claude models that run a preserved thinking check, rewriting an earlier tool result invalidates the thinking blocks after it, and the next request can be rejected. There, use the server-side edits or drop the affected thinking blocks as you prune.